**I added a CLAUDE.md inside a subfolder of my repo, but `/context all` doesn't list it. Is it broken? How do I test it?**

That's expected in Claude Code. A `CLAUDE.md` in a subdirectory of the working directory loads on demand instead of at launch, so it is left out of the **Memory files** list. The sign that it has loaded is a `Loaded` line with the file's path in the terminal. To test a new one, create the file from your own shell instead of having Claude write it. Then ask Claude to read a file in that subdirectory and watch for the `Loaded` line.